**Q: I've registered a hook in the Claude Agent SDK, and now I'm staring at an empty function body. What comes into this function, and what can I make happen from it?**

That function is the hook's callback, the part of a hook that holds your code. The Claude Agent SDK passes it the event's details; for a `PreToolUse` event in Python, these include the tool's arguments and the event name. Your callback returns an output object, and the SDK applies it. Through that object you can allow the operation, block it, modify the input, or inject context into the conversation. To block a tool call in `PreToolUse`, for instance, the returned object carries `permissionDecision` set to `"deny"` inside `hookSpecificOutput`.